As a context manager, `.with_streaming_response` in the Anthropic Python SDK makes sure the HTTP response is reliably closed, and using it that way is required. Within the `with` block, `response.headers.get("request-id")` returns a header and `response.iter_lines()` steps through the body. Its purpose is streaming the response body yourself. Streaming Claude's output as events is a separate feature.

```python
from anthropic import Anthropic

client = Anthropic()

with client.messages.with_streaming_response.create(
    max_tokens=1024,
    messages=[{"role": "user", "content": "Hello, Claude"}],
    model="claude-opus-5-6",
) as response:
    print(response.headers.get("request-id"))

    for line in response.iter_lines():
        print(line)
```